**Q: How does an amendment-history run end? Does it tell me what to do next?**

It ends with options, and the lawyer chooses among them. The amendment-history skill in the commercial-legal plugin of Anthropic's claude-for-legal repository tells Claude to close with the next-steps decision tree defined under `## Outputs` in the plugin's CLAUDE.md. The tree has five default branches: draft the X, escalate, get more facts, watch and wait, and something else. Claude is to customize the options to what the skill just produced, since the defaults are "a starting point, not a lock-in." The skill states the division of roles in one line: "The tree is the output; the lawyer picks."